**A starter prompt for organizing files in Claude Desktop**

Claude Desktop can run a task in which Claude sorts the files scattered across a desktop. A short prompt is enough to describe the job:

```
Please help organize my desktop. Evaluate all of the scattered files and organize based on the contents inside of them.
```

The prompt directs Claude to look at what each file holds and group things accordingly. It is used in a new task, with desktop or folder access granted when prompted and the desktop app kept open.